"WG Member" is a participation level within one specific Model Context Protocol (MCP) group, where WG stands for Working Group. SEP-2149 (Final, created 2025-01-15) keeps it distinct from "Member", the org-wide role defined on the MCP Contributor Ladder in SEP-2148. Holding one does not imply holding the other. A person may be a WG Member of a given group without org-wide Member status, and an org-wide Member may lack WG Member standing in that group.